# Self-test: five questions on self-hosted Claude Managed Agents

Answer each question before reading the explanation under it.

**1. Your company wants to run Claude Managed Agents on its own server. Whom does it ask?**
The Anthropic account team handles access requests. Someone whose Claude Console organization has access already signs in to the Claude Console and switches to that organization.

**2. A client calls Dreams and also defines a session outcome. Do both fail in the same way?**
No. Both hosted features are missing from a self-hosted server, but a Dreams request yields `404` and an outcome definition yields `400`. The Dreams calls come out of the client. The outcome is rewritten as a task description inside a `user.message` event.

**3. Who signs the token for an agent?**
The server does. Workload authorization grants signed by Anthropic aren't available, because a self-hosted server issues its own tokens and signs one for each agent.

**4. A list request hangs and finally returns `529`. What happened, and what comes next?**
The server was under load, held the request for as long as 60 seconds, and timed out. The client waits for the time in the `retry-after-ms` header and tries again. Asking for smaller pages, or sending fewer requests at once, eases the load.

**5. Web tools were never set up on the server. Will saving an agent reveal the gap?**
Only sometimes. Saving fails for an agent that names a web tool and leaves it on. An agent with the default toolset saves and runs, has no web tools, and raises no error. Web tools also depend on the inference provider that the server uses, as fast mode does.